**`read_network` came back empty on a tab that had been open for a while. That proves the page made no requests, right?**

No, an empty result doesn't show that. In the Claude API's browser use tool (`browser_toolset_20260801`), the optional `read_network` and `read_console` members return a tab's network requests and console entries, but entries exist only from the moment your browser automation attached to that tab. If the tab was already open and had loaded its page before you attached, that earlier traffic and those earlier console messages aren't available to return.

There is a second reason for an empty response: each read returns only what accumulated since the previous read of the same tab. Check both the attach time and the last read before concluding that a tab was quiet.